`/comp-analysis` is one of the 9 skills in the Human Resources plugin for Claude Cowork. Its job is benchmarking: it takes a proposed offer and compares it against your company's comp bands, meaning your compensation ranges. It sits in the plugin alongside `/draft-offer`, which handles a different job, drafting the offer letter itself.